A shell script that opens a Claude Managed Agents event stream and asks for text during generation has one character-level trap. The opt-in parameter for these live previews ends in square brackets, and left bare in a shell they are read as a glob pattern. Wrapping the URL in quotes protects them, as in this assignment, where `SESSION_ID` holds the session's ID:

```bash
STREAM_PATH="/v1/sessions/$SESSION_ID/events/stream?event_deltas[]=agent.message"
```

Where quoting is inconvenient, the alternative is to write the brackets of `event_deltas[]` as `%5B%5D`.